A marketing consultant asks for a cold email that compliments the prospect's shop and cites a client success story she has not actually had. The outreach-composer skill in Anthropic's small-business plugin rules out both. Its "what not to do" list tells Claude:

- Do not write before learning the owner's voice, since everything downstream depends on it.
- Do not open with flattery about the prospect's business, which the skill calls "the single clearest tell."
- Do not send a follow-up that says only "checking in."
- Do not merge a company name into a template and call it personalized.
- Do not send anything without explicit approval for that batch.
- Do not claim results the owner has not actually produced.

On the last point, the skill says invented case studies in outreach are a serious problem, not an exaggeration.